Priya runs IT for a furniture manufacturer. A contractor was supposed to start connecting the staff directory to the company's Claude organization last month, but nobody can say whether the work ever began, or whether someone later tore it down.

The Claude Compliance API activity feed, `GET /v1/compliance/activities`, records both moments. An activity of type `org_directory_sync_add_initiated` (object `OrgDirectorySyncAddInitiated`) means that organization directory sync setup was initiated. An activity of type `org_directory_sync_deleted` (object `OrgDirectorySyncDeleted`) means that the directory sync was deleted. Priya filters for both:

```
GET /v1/compliance/activities?activity_types[]=org_directory_sync_add_initiated&activity_types[]=org_directory_sync_deleted
```

The `actor` on each result shows who acted, and the optional `created_at` shows when. Starting the setup is a separate event from turning sync on, which appears as `org_directory_sync_activated`. A page can hold fewer than `limit` activities while `has_more` is `true`, so she keeps paging until it is `false`.